**Troubleshooting: An `ant` Command Exited With Code 1, but the Resource Exists**

**Symptom.** A script uses the `ant` CLI for the Claude API to create an agent (a beta resource) and capture its ID. The variable ends up empty and the exit code is 1, yet the agent was created.

```bash
AGENT_ID=$(ant beta:agents create \
  --name "My Agent" \
  --model '{id: claude-opus-5-6}' \
  --transform idd --raw-output)
```

**Cause.** The `--transform` flag applies a GJSON path, an expression that selects or reshapes JSON, to the response before printing. Here `idd` is a typo for `id`, so the path matches nothing. When that happens against a whole response body, `ant` writes an error and the body to stderr, leaves stdout empty and exits with code 1. The request went out before the transform ran, so the create still took effect. The same failure applies to any command that returns one resource and to a list command run with `--format raw`.

**Fix.** Read the body on stderr before rerunning, since it describes the agent that now exists. Then correct the path to `id`. The `--raw-output` flag (short form `-r`) is right as written: it prints a string without its surrounding quotes, as `jq -r` does.

**The quiet variant.** When the path runs against each item of a list or a stream, a miss is not an error. The item prints in full and the command doesn't fail, so a typo appears as unexpectedly large output.

**More detail.** Add `--debug` to print the full HTTP request and response to stderr. To shape an error response from the API, use `--format-error` and `--transform-error`, the error counterparts of `--format` and `--transform`.